# Questions and Answers: Cooking with the Gambit Robotics Device

These answers draw on Anthropic's case study of Gambit Robotics, whose kitchen device is powered by Claude. The case study does not state which Claude version the device uses.

**Can it read a handwritten recipe?**
Yes. Claude reads recipe text from photos, including handwritten ones, through optical character recognition (OCR). Co-founder Nicole Maffeo considers this secondary: "OCR matters, but reasoning and extended context matter more." She locates Claude's real differentiator in reasoning through complex, real-world situations while sustaining long-running context and natural conversation.

**What happens to a recipe once it is loaded?**
Whether it arrives by photo, URL or voice, Claude pulls out ingredients, steps, times and temperatures. It sorts these into prep steps, cooking steps and components like protein, sauce and sides, and then sequences a live timeline across burners with actions such as add, stir, flip, reduce heat and remove.

**Does it look at prep work?**
Users can show the device something like chopped vegetables, and Claude evaluates readiness for the next step. Over time, recipes are personalized to how that user really cooks.

**What is its manner like?**
Maffeo compared Claude's responses to "a calm, competent sous-chef next to you, not a robotic checklist or a verbose explainer." In her view, that trust and clarity are critical when AI guides people in a physical environment.

**What did testers say?**
After six months of testing across multiple prototypes, the feedback heard most consistently was that Gambit's real-time, recipe-specific guidance sets it apart, adapting when cooks move faster, slower or out of order.